**Advisor tool: three things that trigger the model requirement**

The advisor tool works with async tools in the Claude Messages API under one condition. If the request contains any of the following, the advisor's `model` must support async tools:

* the wait tool
* a running result, sent while an async call is in progress
* a late result, sent for an async call later in the conversation

A request that has one of these and names an advisor model without that support returns a 400 error.